What a Terraform configuration can learn about a tunnel's CA certificate comes to five String values that you read but cannot set. Three are timestamps (`created_at`, `expires_at` and `archived_at`), one is the certificate's `fingerprint`, and the last is `id`, the `tcrt_...` identifier of the certificate. Together they make up the read-only part of the schema for `anthropic_beta_tunnel_certificate`, a data source in the Anthropic Terraform provider.